`setup.force=true` is the Helm setting used to run setup and issue a server certificate from a new certificate authority (CA) that you supplied to a Claude Enterprise MCP tunnel. After pointing `certificates.caSecret` at the new CA's Secret, upgrade at your recorded chart version and digest:

```bash
helm upgrade mcp-tunnel \
  oci://us-docker.pkg.dev/anthropic-public-registry/charts/tunnel:<chart-version>@<chart-digest> \
  -n mcp-tunnel \
  -f values.yaml \
  --set setup.force=true
```

With Argo CD, run one full sync with `setup.skip: false` instead, then set it back to `true`.